Six platform options exist for running a Claude agent that works in a browser or on a desktop through the SDK, and all six carry beta status. Two are on Google Cloud: Claude Models on Google Cloud in its Anthropic managed form and in its Google managed form. The other four are Microsoft Foundry, Claude Platform on AWS, Amazon Bedrock, and the Claude API. The features in question are the browser and computer toolsets of Anthropic's Python and TypeScript SDKs.